**How does my MCP server tell clients that it offers prompt templates at all? And what is this `listChanged` thing I keep seeing?**

Under Model Context Protocol (MCP) specification version 2026-07-28, a server that supports prompts MUST declare the `prompts` capability in its `DiscoverResult`. The declaration looks like this:

```json
{
  "capabilities": {
    "prompts": {
      "listChanged": true
    }
  }
}
```

The `prompts` key announces that the server supports prompts, which are templates of messages and instructions for language models. The `listChanged` flag inside it indicates whether the server will emit notifications when the list of available prompts changes. In the example above it is `true`, so this server is stating that it will send those notifications. Declaring the capability also obliges the server to answer `prompts/list` requests.